Internationalizing the content of a Model Context Protocol (MCP) Server Card has to wait on a wider decision: an i18n approach that applies across all of MCP must be defined first. Until that happens, the subject stays on the out-of-scope list in the charter of the MCP Server Card Working Group, the body responsible for the card's definition, format and discovery.